**Q:** `weatherTool := toolrunner.NewBetaToolFromJSONSchema(...)` won't compile. Why? Also, what's the argument order?

**A:** The function returns two values, the tool and an error, so a single variable on the left fails. It belongs to the Anthropic Go SDK's beta tool runner, and it takes the tool's name, then its description, then the handler that runs when Claude calls the tool:

```go
type GetWeatherInput struct {
    City string `json:"city" jsonschema:"required,description=The city name"`
}

weatherTool, err := toolrunner.NewBetaToolFromJSONSchema(
    "get_weather",
    "Get current weather for a city",
    func(ctx context.Context, input GetWeatherInput) (anthropic.BetaToolResultBlockParamContentUnion, error) {
        return anthropic.BetaToolResultBlockParamContentUnion{
            OfText: &anthropic.BetaTextBlockParam{Text: "Sunny in " + input.City},
        }, nil
    },
)
if err != nil {
    log.Fatal(err)
}
```

No schema argument appears in the call, because the schema is generated from the `jsonschema` tags on the handler's input struct. Check `err` before you hand `weatherTool` to the runner.